`track_progress` is an input of Claude Code Action (`anthropics/claude-code-action@v1`) that turns on progress tracking when set to `true`. It matters because the action's two modes treat tracking comments differently. Interactive mode, used when no `prompt` is given, creates tracking comments with progress indicators. Automation mode, used when a `prompt` is given, does not create them by default in v1. That default is intentional and is meant to reduce noise in automated workflows.

```yaml
- uses: anthropics/claude-code-action@v1
  with:
    prompt: "Review this PR for performance issues"
    track_progress: true
    anthropic_api_key: ${{ secrets.ANTHROPIC_API_KEY }}
```